Kwame maintains a Model Context Protocol (MCP) client at a fintech company. He has sketched a detailed protocol change over several evenings and intends to walk through every field at the next finance meeting, hoping to leave with the design settled.

He should adjust his expectations of the MCP Financial Services Interest Group (FSIG). Discussion at FSIG meetings is free-flowing, and the Facilitators, who lead the group, help route detailed technical work to MCP Working Groups (WGs). FSIG may discuss and recommend potential solutions, but it does not substitute for a WG's delegated technical decision-making and delivery role. Kwame can present the underlying problem, outline his idea, hear whether other institutions share the need, and let the Facilitators help direct the field-by-field work to the relevant WG.